A junior analyst at an investment bank has inherited a spreadsheet forecast from a colleague who moved teams, and she suspects that some of the numbers are wrong. She wants help finding the errors before the file goes to her manager.

Claude for Financial Services, Anthropic's anthropics/financial-services repository on GitHub, includes a slash command for this job. The `debug-model` command belongs to the financial-analysis vertical plugin, one of the repository's bundles of skills, slash commands and data connectors. Its header states its purpose and the argument it takes:

```
---
description: Debug and audit a financial model for errors
argument-hint: "[path to .xlsx model file]"
---
```

She runs the command and gives it the path to her .xlsx workbook. The repository describes its output as analyst work product drafted for review by a qualified professional, so she remains responsible for verifying the findings.